Who leads a trial, who sponsors it, who funds it and which version is in hand are all recorded at the front of the protocol. The Principal Investigator, the funding NIH (National Institutes of Health) Institute or Center, the title, the Protocol Number, a Version Number written `v.<x.x>` and a date each have a field. Two fields are conditional: the National Clinical Trial (NCT) number is entered if available, and the Investigational New Drug or Investigational Device Exemption (IND/IDE) sponsor if applicable. That is the title page of `FDA-Clinical-Protocol-Template.md` in the anthropics/healthcare clinical-trial-protocol skill.